While reviewing a pull request for an official Claude Code plugin, Aiko has to judge which analytics property names will be accepted.

Claude Code's `telemetry` mod allows a property key, or a member of a Choice (a string named together with the list it is chosen from), to be a lowercase token or camelCase or PascalCase words. It is sent as spelled. Such words use letters and `_`, with at most one abbreviation of up to four letters and one number of up to two digits placed after a lowercase letter. `costUSD` fits.

Other text containing a capital is refused, as are `pluginId` and a repeated key, in any case. The key that holds a Choice has a narrower rule: lowercase or plain camelCase, and no respelling of a key the CLI reads by one spelling, such as `modelId`.